Tamper evidence for Access Transparency events does not depend on trusting Anthropic's serving systems. An organization can run the checks on its own infrastructure, validating inclusion and consistency proofs against a signed, append-only record of its events. A successful check shows that the history of human access by Anthropic personnel remains unaltered. The record used for this is the transparency log, which is in beta and holds the events recorded after it was created.